The `temperature` field behaves differently by model in the Claude API's OpenAI SDK compatibility layer. Its range is 0 to 1 inclusive, and a value greater than 1, such as 1.5, is capped at 1. Claude 4.7 and later models and Claude Mythos Preview are stricter: any value below 1 returns a 400 error. For those models, omit the field.